**Claude Tag example: ticket attribution and the customer**

Claude Tag appears in a Claude Academy example where it processed the transcript of a customer call that a recorder had posted in a project channel. Claude replied without a person tagging it, because the recorder's post included @Claude and Respond automatically was on. In that example the tickets it filed were under Claude's name, and nothing was sent to the customer.